**Why an MCP server shows as pending at session start**

An MCP (Model Context Protocol) server that appears with `status: "pending"` in `init` is still connecting. Release 0.3.142 of the Claude Agent SDK for TypeScript made background connection the default, a breaking change that lets a session begin at once without waiting for slow servers. When one particular server has to be available in the first turn, add this to it:

```ts
alwaysLoad: true
```

To get back the earlier wait of up to 5 seconds ahead of the first query, set `MCP_CONNECTION_NONBLOCKING=0`.